Anthropic's grow-pipeline skill, in the small-business plugin, honors a docx, md, notion or canva output preference by delivering the same content in that form. That means a DOCX or markdown file, a Notion page created via the connector at a named destination and never overwriting, or a Canva Doc created via the Canva connector. Each run makes a new Canva design named with the date, and tables become lists. When Notion or Canva is not connected, the skill falls back to its visual HTML artifact and says that is why.